**Do I have to add code execution for web fetch filtering?**

*I read that dynamic filtering in Claude's web fetch tool runs code to trim fetched pages. So I need to list the code execution tool in `tools` as well, right?*

No. Dynamic filtering does run on the code execution tool, but the API enables that tool for the request automatically. Your `tools` array needs only a web fetch version that supports filtering, meaning `web_fetch_20260209` or later. With the Python SDK, this argument to `client.messages.create` is enough:

```python
tools=[{"type": "web_fetch_20260318", "name": "web_fetch"}]
```

Use Claude 4.6 or a later model, or Claude Mythos Preview. Claude can then write code to filter the fetched content before it reaches the context window.